**Can someone's claude.ai memory come into our 3P deployment through an import? How would I block it?**

It can. In Claude Desktop 20.10192.0 or later on third-party (3P), with `enabled` on under `claudeAiImport`, a claude.ai data export can bring along the memory that Claude has of the user on claude.ai. The import wizard shows a checkbox for this memory. The box is already selected when the user signed in to claude.ai to get the export.

After the import, Claude starts using that memory immediately, and scheduled tasks use it when they run too. As an administrator, you keep it out by turning off memory for everyone.